**I'm on hotel Wi-Fi trying `claude --teleport`, and the error mentions api.anthropic.com. I only want my cloud session back, so what's going on?**

Claude Code tried to load your organization's policy for cloud sessions and had no route to the API. In that case the message is:

```text
Cloud sessions aren't available: couldn't reach api.anthropic.com to load your organization's policy. Check your network or proxy.
```

It shows up when you start, resume, or message a cloud session from your shell with a flag such as `--cloud` or `--teleport` and the policy request fails for lack of a route. Check your network or proxy, then run the command again. Versions before v2.1.296 printed `Couldn't verify your organization's policy for cloud sessions` for this failure.